**`must be one plain email address`: before and after**

`must be one plain email address` flags an address in the settings of a self-hosted Claude Managed Agents server that isn't in the `local@domain` form. Display names are not allowed. A value such as `Risk Alerts <alerts@example.com>` has one, and the corrected value is `alerts@example.com`. The message is found in the server log, and the `check-mail` command shows mail errors too. Restart the server after rewriting the address.